"Securing & Governing Claude: The Compliance API and Security Integrations", an Anthropic webinar, is organized around three topics. The first is Compliance API essentials: what the Claude Compliance API exposes and how Primary Owners turn it on. The second is fitting Claude into the security stack a team already runs. The third is future evolutions of the Compliance API, meaning what Anthropic is building toward in order to deepen programmatic access to usage data.